`MessageDisplay`, the Claude Code hook event that replaces displayed assistant text, behaves differently in non-interactive runs, including Agent SDK queries and `claude -p`. There it runs once per assistant message, after the message completes, instead of once per batch of lines. In that single call `index` is `0`, `final` is `true`, and `delta` contains the whole message. An excerpt of the input:

```json
{
  "hook_event_name": "MessageDisplay",
  "index": 0,
  "final": true,
  "delta": "Here is the plan:\n"
}
```

Collecting `delta` per message yields the same total text in interactive and non-interactive runs.